The command-development skill in Anthropic's plugin-dev toolkit summarizes seven best practices for Claude Code slash commands. Single responsibility means one command with one clear purpose. Clear descriptions make the command discoverable in `/help`. Arguments are always documented with `argument-hint`. Minimal tools means using the most restrictive `allowed-tools`. Thorough testing verifies that all features work. Comments explain complex logic. Error handling considers missing arguments or files.